**Q: How can a backend test pass without a screenshot in riv2025-long-horizon-coding-agent-demo?**

It passes through an alternative verification path added for issue #22, in commits on the `kb/improved-harness` branch of Anthropic's now archived repository. Before the fix, `src/security.py` required a Playwright screenshot and console file for every passing test. The fix created a script, `frontend-scaffold-template/backend-verify.cjs`, which runs shell commands and produces `-result.txt` and `-console.txt` artifacts. `src/security.py` was then changed to accept, in place of screenshots, a `-result.txt` file containing this sentinel marker:

```
VERIFIED_BY: backend-verify.cjs
```

The repository's README advises reviewing the test-verification gates against your own threat model before deploying to an account with real workloads or data.